A nightly job at a small publisher uses the Python Claude Agent SDK to tidy up chapter files. Only the finished files matter, and nothing reads the intermediate messages. Hannah, who maintains the job, notices that no checklist activity shows up on the newer model she moved to, and she wonders whether long jobs will now lose their place.

She doesn't need to change anything. Claude Code gives its task-tracking tools, such as `TaskCreate` and `TaskUpdate`, by default only to Claude Opus 4.7, Claude Sonnet 4.6, Claude Haiku 4.5 and earlier models (v2.1.268 and later). Newer models track multi-step work without a written todo list.

Opting in, for example with `env={"CLAUDE_CODE_ENABLE_TODO_TOOLS": "1"}`, is for applications that read those tool calls to log task activity or render a progress display. Hannah's job does neither, so she leaves the session as it is.